**403 when listing chats with an admin key**

*My key starts with `sk-ant-admin01-`, so I assumed it could reach everything. `GET /v1/compliance/apps/chats` gives me 403 Forbidden. Is something misconfigured?*

The 403 is the expected result for that key type. A key beginning with `sk-ant-admin01-...` is an Admin API key, and the Compliance API's chat, file, project, and attachment endpoints are not available to Admin API keys. Any call to them authenticated that way returns 403 Forbidden.

Switch to a Compliance Access Key (`sk-ant-api01-...`) created in claude.ai with the `read:compliance_user_data` scope, and send it in the `x-api-key` header. These endpoints also require that your organization be a Claude Enterprise organization.